Model Context Protocol (MCP) addresses the cost of integrating Claude with a large service. GitHub alone covers repositories, pull requests, issues, projects and much more. Without MCP, a developer who wants Claude to answer questions about all of that must create a very large number of tool schemas and functions, then write, test and maintain the integration code, which remains a maintenance burden for as long as the application runs.